The Ultipa plugin for Claude is built as a Model Context Protocol (MCP) server. It covers two kinds of deployment: Ultipa Cloud, and any Ultipa GQLDB instance that is self-managed. The Claude marketplace listing puts this as "Model Context Protocol server for Ultipa Cloud and any self-managed Ultipa GQLDB instance," so it is not limited to the cloud service.